For a hiking app, a developer defines a weather lookup that needs a place and can also take a temperature unit. He wants to show Claude a call with the unit and a call without it, and wonders where in the tool's JSON such samples belong.

The Claude API takes them in `input_examples`, an array of example input objects that sits beside `name`, `description` and `input_schema` in the tool definition. No beta header is needed.

```json
{
  "name": "get_weather",
  "description": "Get the current weather for a location",
  "input_schema": {
    "type": "object",
    "properties": {"location": {"type": "string"}, "unit": {"type": "string", "enum": ["celsius", "fahrenheit"]}},
    "required": ["location"]
  },
  "input_examples": [{"location": "San Francisco, CA", "unit": "fahrenheit"}, {"location": "New York, NY"}]
}
```

Both examples include the required `location`. Only the first includes the optional `unit`, and both display the city-and-state format.